**Our platform has hundreds of distinct operations. Even grouping tools by task won't cover it all. What design works at that size?**

For services on the scale of Cloudflare, AWS or Kubernetes, Anthropic's April 22, 2026 article says an intent-grouped toolset likely won't suffice and recommends designing the Model Context Protocol (MCP) server for code orchestration. You expose a thin tool surface that accepts code. The agent writes a short script, your server runs it in a sandbox against your API, and only the result comes back. Anthropic names Cloudflare's MCP server as the reference example: two tools, `search` and `execute`, cover about 2,500 endpoints in roughly 1K tokens.